An organization developer who opens the Claude Console can look at MCP tunnels but can't edit them, because changes there are reserved for the admin organization role. An API key isn't the credential for tunnel management on Claude Platform either. The one that works is an access token obtained via Workload Identity Federation, and its scope is named `workspace:manage_tunnels`.